**Printing Claude's text live in Go**

Hi all! My little terminal app streams from Claude with the Anthropic Go SDK, and the loop runs fine, but I can't work out how to pull just the words out of each event. Any pointers?

**Answer:** Use two nested type switches. The outer one picks out `anthropic.ContentBlockDeltaEvent`, an event that carries an incremental piece (a delta) of a content block. The inner one checks whether that delta is an `anthropic.TextDelta`, whose `Text` field you print:

```go
stream := client.Messages.NewStreaming(ctx, params)
defer stream.Close()

for stream.Next() {
    event := stream.Current()
    switch eventVariant := event.AsAny().(type) {
    case anthropic.ContentBlockDeltaEvent:
        switch deltaVariant := eventVariant.Delta.AsAny().(type) {
        case anthropic.TextDelta:
            fmt.Print(deltaVariant.Text)
        }
    }
}
if err := stream.Err(); err != nil {
    log.Fatal(err)
}
```

Note that `AsAny()` appears twice: once on the event and once on `eventVariant.Delta`.